Newest first or oldest first? A developer at a cruise line is choosing how to sort the feed of course activity that a weekly job sends to the crew-careers app, and she wants next week's run to pick up where this one stops.

For Claude Academy enrollments, each a member's record in a single course, oldest change first is the order that allows this. The Admin API call in the Python SDK asks for it with two arguments:

```python
enrollments = client.organization.academy.enrollments.list(
    order_by="updated_at", order="asc", limit=1000
)
```

With `order_by="updated_at"` and `order="asc"`, the list opens with the enrollment that changed longest ago. The last one read marks the job's position, so a later run can begin there and fetch only what changed. The endpoint is limited to Claude Enterprise organizations, excluding any with HIPAA readiness enabled.